An email from Anthropic tells a classroom lesson-planning platform that its school district clients will apply directly. Meanwhile, an engineer is still blocked on a task to obtain a qualifying-customer file and a comparison script.

That task can be closed. Enterprise Frontier Safeguards (EFS) onboarding on Claude Platform has two paths. The standard path has three opening steps: check eligibility against Anthropic's list, create and mark the user profile, and wait for approval. The other path, for customers who apply to Anthropic, replaces steps 1–3 when Anthropic has told the platform that its customers apply directly. It uses neither the eligibility list nor the matching script.

On this second path, the platform accepts the EFS terms during organization setup even if it accepted the zero data retention (ZDR) terms, and it serves each district as a customer without EFS until the last step.